"Our editors already have AI assistants, so why would we need this?" asks Ravi, a systems administrator. His actual problem is a batch job that must update configuration files on a machine where nobody has a full-featured code editor open.

That is one of the cases where Claude's text editor tool in the Claude API is valuable. There are three: building an application that needs to edit files programmatically, working in an environment without access to a full-featured code editor, and integrating file editing directly into a Claude-powered application. Ravi's batch job matches the first two. He includes the tool's schema stub for his model in the job's requests and writes the functions that view files and replace text, because Claude requests these operations and his code performs them.